**Would this result let Claude answer the person?**

A good test of an MCP tool begins with an actual user request. For "a room for six people at 10 a.m.", work out which inputs Claude would send to `find_available_rooms`, send them yourself, and judge whether the response contains enough for Claude to reply. One precaution comes first: if a tool changes data, the server must be pointed at test data before you call it. The testing tool for making these calls by hand is the MCP Inspector.